agency-multi-account is an item included in AdWhispr Ads & Marketing Agent, a plugin in the Claude marketplace. According to the listing, it runs several clients' ad accounts from one chat. It shows every connected account, reviews each client's performance in turn, and applies approved changes account by account without mixing the accounts up.